Environment variables like `ANTHROPIC_SERVICE_ACCOUNT_ID` are not the only way to hand Workload Identity Federation settings to a Claude Platform client. In application code, the values can be passed explicitly when the Anthropic SDK client is constructed. In a shell script, they can be given directly to an `ant` command. The `ant` CLI takes the path to the identity token as `--identity-token-file`, the service account as `--service-account-id`, the organization as `--organization-id` and the rule as `--federation-rule`.